**How host files reach the MCP tunnel client container**

On the host of a Docker Compose MCP tunnel for Claude Enterprise, the client's config is `./config/tunnel-client.yaml`. Inside the container it shows up as `/etc/tunnel-client/config.yaml`, which is where `connect --config=` looks. The connect token arrives the same way, as a single read-only file:

```yaml
{type: bind, source: ./data/connect-token, target: /etc/tunnel-client/connect-token, read_only: true, bind: {create_host_path: false}}
```

This inline `type: bind` form, with `create_host_path` set to `false`, is the pattern for all file mounts of both `tunnel-client` and `mcp-proxy`.